**Q: Just confirming: one self-hosted Claude Code setup covers the whole team no matter where they start sessions? No separate configuration for web and desktop?**

That's right. According to Anthropic's August 6, 2026 announcement of the public beta, Claude Code sessions from every supported surface route to the same self-hosted environment, meaning the environment the organization runs on its own infrastructure. A surface is a place where a session is started, and Anthropic names the web, mobile, desktop and routines as starting points. An organization sets the environment up once, and it works wherever the team starts a session.